**`user.define_outcome` in Claude Managed Agents**

`user.define_outcome` is one of two ways to kick off a session, a single run of an agent in Claude Managed Agents. It is sent with a rubric, a set of gradeable criteria, and the harness iterates and grades until the rubric passes. This is the default kickoff when the job is one deliverable, such as a report or a PR. The other kickoff is `user.message`. Pick one of the two and never use both.